Shutting down a single self-hosted Claude Managed Agents session (beta) works by asking the worker responsible for it, identified through the environment ID and the work item ID. Java and Rust developers call `client.beta().environments().work().stop()`, Go and C# developers `client.Beta.Environments.Work.Stop()`, PHP developers `$client->beta->environments->work->stop()`, and Python, TypeScript and Ruby developers `client.beta.environments.work.stop()`. The CLI offers `ant beta:environments:work stop`. Each of these corresponds to `POST /v1/environments/{environment_id}/work/{work_id}/stop`.